An error code came up early in Sam's Claude Code session, and he wants to find it with the search tools he already knows. He works inside tmux and prefers reading long text in his editor.

With the transcript viewer open (`Ctrl+O` toggles it), two keys hand the conversation to outside tools. Pressing `[` writes the full conversation to the terminal's native scrollback, where `Cmd+F`, tmux copy mode, and other native tools can search it. Pressing `v` writes the conversation to a temporary file and opens that file in `$VISUAL` or `$EDITOR`.

Sam uses `[` for a quick lookup in tmux copy mode and `v` when he wants to read the exchange in his editor. Both keys require fullscreen rendering, and `/tui` with no argument reports which renderer Claude Code has active.